At a toy manufacturer, a developer adds a saved, named login to scripts that had relied on environment settings for the company proxy's address and credentials. The proxy's logs stop showing those scripts' traffic.

The cause is the `ant` CLI's `--profile` flag, which selects a named profile for one command. With it, requests to the Claude API ignore `ANTHROPIC_BASE_URL`. They also ignore any `Authorization` or `X-Api-Key` line in `ANTHROPIC_CUSTOM_HEADERS`, the variable that adds custom HTTP headers. The exception is a command that has a key or token piped to it.

To send the traffic through the proxy again, name it with the `--base-url` flag, which overrides the API base URL:

```bash
ant --profile staging --base-url https://proxy.example.com models list
```

The address can instead be stored as the profile's `base_url`. Running a command with `--debug` prints its full HTTP request to stderr for checking.